A Slack user who receives only one or two data points has no trend lines or associated metrics to guide a "sniff test," and will likely accept a confidently wrong number when it isn't data they look at regularly. Anthropic's data team gave this in August 2026 as the reason stale instructions are especially damaging in its Claude Tag analytics agent. Renamed columns, corrected metric definitions and deprecated tables can arrive several times a day, and an agent working from an old copy answers wrongly with full confidence. The team's rule is to refresh skills, Claude's markdown instruction files, as often as the data models.